Filling a role at a nonprofit involves a job post, an interview guide, and a scoring rubric, and ready-made skills from Anthropic can write all three. The same set of skills plans onboarding for a new hire and draws on the organization's own handbook to answer questions from staff. They are the hiring skills in the Claude for Nonprofits plugin.